Elena maintains a customer-support bot built on Claude Platform. A teammate mentions in passing that requests to their workspace now have to name a particular profile, and she wants to find the change behind that. Anthropic's Compliance API records it. When a user profile is attached to a workspace, inference requests served by that workspace must name that profile, and the attachment is logged as the activity type `platform_workspace_user_profile_attached`. Elena asks the activity feed for that type alone:

```
GET /v1/compliance/activities?activity_types[]=platform_workspace_user_profile_attached
```

The endpoint lists activities for the authenticated tenant, meaning the caller's parent organization, or the organization itself when it has no parent. An entry for her workspace tells Elena that a profile was attached and that her bot's inference requests to that workspace need to name it.